Every Monday, an architecture firm's office manager types new hires' addresses into a form so that they can join the company's Claude organization. The developer of the firm's onboarding app wants this to happen when a hire is entered, and plans to compute a link deadline in the app.

For a Claude Enterprise (claude.ai) organization, the Admin API endpoint `POST /v1/organizations/invites` sends the invitation email itself. It returns the invite with a server-assigned `expires_at`, so the app should read that value instead of calculating one. The `role` must be `user` or `managed`. A `user` invite without groups needs an Enterprise Admin API key with the `write:members` scope. In the Python SDK:

```python
client = anthropic.Anthropic()

invite = client.organization.invites.create(
    email="newhire@example.com",
    role="user",
)

print(f"expires_at: {invite.expires_at}")
```